**Memory tool and beta headers**

The memory tool (`memory_20250818`), which lets Claude keep files across conversations, is a stable Claude API feature and requires no beta header. A Python SDK call to `client.messages.create` with `tools=[{"type": "memory_20250818", "name": "memory"}]` is enough to declare it. What does live in the SDK's beta namespace is the convenience layer: the memory helpers, such as `BetaAbstractMemoryTool` and `BetaLocalFilesystemMemoryTool`, and the tool runner, reached in Python as `client.beta.messages.tool_runner`.